**Q: Every QBR cycle I lose days gathering account details and writing up the story for each customer. I'd love to hand the first draft to an agent. Could the Agent SDK workshop's tools cover that?**

They can. Anthropic's Agent SDK workshop (anthropics/agent-sdk-workshop) includes an idea called QBR prep, which pulls account data and a playbook and then drafts the QBR narrative.

QBR prep works with the workshop's existing tool library and uses three tool categories from it: `support`, `knowledge` and `memory`. The workshop maps two sub-agents to it, `researcher` and `writer`. The output that the idea describes is a draft of the narrative.